**Accuracy floor**

The accuracy floor, in an eval for choosing among Claude models, is the share of cases a model has to get right before you would ship it. A case is one input to your prompt together with the answer you expect. You fix the floor before looking at what any model costs. The ordering matters because a Claude model that falls short of the floor is useless at any price, much as a ladder too short for a wall is no bargain however cheap it is.